**Submit for review**, under **Connectors** on an OAuth app's **Settings** tab in the Claude Console, starts the review request for sign-up from your connector (signing in with Claude beta). Switch to your organization's default workspace before clicking it, since a request from another workspace fails. In the **Submit connectors for review** dialog box, select up to 10 connectors whose servers use this app's client ID, then click **Submit for review** there.